RAG (retrieval augmented generation) depends on timing and order. External data is retrieved at runtime, at the point when a query is sent to the language model. The system must first retrieve information from the knowledge base that is relevant to the input prompt. That information is then passed to the model, for example Claude, together with the original query, and the model uses it to guide the output it generates.